Getting from a raw finding to a row in the Quality Register takes eight steps. The finding is captured in a structured way, the requirement is cited, and the suspect quantity is scoped with its reasoning shown. Parts are located across all five locations, containment is recommended for each location in order of urgency, and earlier nonconformance reports and corrective and preventive actions (CAPAs) are searched. Parts at a customer call for an escape notification draft, and the register row is written last. This is the quick-start sequence of `ncr-writeup` in Anthropic's Claude for Manufacturing plugin.